`quickEntryScreenshotsEnabled` is a boolean key, available since version 3.6556.1, for Claude Desktop on third-party (3P) deployments. It lets macOS users screenshot their screen or other apps' windows in Quick Entry. When it is off, the app never asks for Screen Recording access, and another app's window that a user mentions with @ in a chat arrives without its picture. The key does not cover screenshots taken with the operating system's own tools and pasted in, or pictures that Claude takes of its own content. A local MCP server or desktop extension can still capture the screen; see `isLocalDevMcpEnabled` and `isDesktopExtensionEnabled`.